Some remote MCP servers stay untouched by Claude for Excel, PowerPoint, Word or Outlook until the user picks "Connect" in the "Connectors" menu. Following sign-in, the add-in attaches the user's token as `Authorization: Bearer` to each request, plus whatever `headers` the admin configured, and it reconnects on every load for as long as it has the token. On third-party platform deployments, this is the behavior of an `mcp_servers` entry whose `discover` field is `true`:

```json
{ "url": "https://mcp.example.com/mcp", "discover": true }
```